**Joining SDK and CLI traces end-to-end (Python Agent SDK)**

Traces from a Python application using the Claude Agent SDK and traces from the CLI subprocess could be linked end-to-end starting with version 0.1.60. The link depended on one condition: an OpenTelemetry span had to be active. In that case the W3C trace context, carried as `TRACEPARENT` and `TRACESTATE`, was handed to the subprocess. The release called this feature distributed tracing, and the optional OpenTelemetry support for it comes from this command:

```
pip install claude-agent-sdk[otel]
```